**Does it matter where our user profiles are kept, or that we have none yet, when setting up ZDR on Amazon Bedrock?**

It changes your first move. The normal case is profiles in an organization on the Claude API, which is the organization you link. If your user profiles are on Claude Platform on AWS, ask your Anthropic account team how to get zero data retention (ZDR).

A company that uses Claude only through Amazon Bedrock might have no Anthropic organization at all. In that case, the admin creates a free account in the Verification Portal at https://portal.anthropic.com and selects **Company or organization**. Do this before anyone requests access in AWS. You create the user profiles in that new organization later.